**Claude gave me a correlation matrix from my CSV but no commentary. I assumed it always explains the chart. What did I miss?**

The commentary depends on your wording. When you ask the Claude app to chart data, include the line "flag anything that surprises you." With it, Claude brings interpretation alongside the matrix, pointing out which cells deserve attention and which cut against the expected story. Leave it out and you receive the grid, with the reading left to you. On one survey of study habits and GPA, the line produced two flags: attendance outpredicted study hours on GPA, and screen time barely touched GPA directly. Check such flags yourself, since a striking cell may be a confound or a quirk of the sample.